**A `regex` grader that misses text visible in the trace**

The `regex` grader in Claude Code's `claude plugin eval` passes when its `pattern` is found in its `target`. Three things commonly stop it from matching text that appears in the trace. Its default `target` is `last_message`, so the trace isn't searched unless chosen. A `trace` target is JSON, line by line, so quotation marks appear as `\"`. Finally, patterns follow JavaScript syntax, which means inline `(?i)` isn't supported and case-insensitivity belongs in `flags`.

```yaml
target: trace
flags: i
```